**Confirming scopes before building on the Zoom Chatbot API**

Before implementing a Zoom Chatbot API call such as `sendChatbot` or `editChatbotMessage`, a developer should look up its exact scopes (named permissions) on the Zoom API Hub page for that operation. The reason is that each operation defines its own scope names, and these are frequently granular scope names. This advice comes from `chatbot.md`, the Chatbot reference in the rest-api skill of the Zoom plugin, a partner-built Claude plugin in Anthropic's `knowledge-work-plugins` GitHub repository.